Two weeks after moving a travel itinerary planner to a cheaper Claude API configuration, the developer wants proof of savings for his manager. His spreadsheet mixes numbers from two different reporting APIs, and the planner shares an API key with another product.

Savings are confirmed in the usage and cost reports after cutover, but only where the traffic is attributable. A shared key can prevent that, so he first checks whether the planner's traffic can be told apart.

If it can, the before and after figures must be comparable. Both sides come from the same API and use the same bucket width, the time interval that the report groups data into. Both ends of each range fall on bucket boundaries. The `ending_at` value is at or before a `data_refreshed_at` value he has already seen, which keeps the range within refreshed data.